**Q: A while ago I kicked off a few background sessions in Claude Code at once, and one of them came up with none of my plugin's skills or MCP servers and never got them back. What was going on there?**

It matches a problem fixed in Claude Code v2.1.251. Before that release, a background session that started while another Claude Code process was refreshing a plugin marketplace could come up without any of that marketplace's skills, agents, hooks, and MCP servers, and it stayed that way for its whole run. One trigger was a sibling session running the marketplace auto-update at that moment.

Version 2.1.251 kept the marketplace's plugins available to a session starting during such a refresh. Background sessions are the ones managed in agent view (`claude agents`, research preview).